As many as 100,000 individual Message creation requests fit in one Message Batch on the Claude API, and a batch needs at least one. Each of them pairs an identifying string, `custom_id`, with an object named `params` that contains the Messages API creation parameters for that single request. These pairs are sent to the beta endpoint `POST /v1/messages/batches` as the items of the body's `requests` array.